**Q: Minimal Rust example for creating a Managed Agents cloud environment?**

**A:** Build an `EnvironmentCreateParams` with a name, give it a cloud config, and pass it to the beta `environments().create` method of the Anthropic Rust SDK. All three types come from `anthropic::types::beta::environments`:

```rust
use anthropic::types::beta::environments::{
    BetaCloudConfigParams, BetaLimitedNetworkParams, EnvironmentCreateParams,
};

let network = BetaLimitedNetworkParams::new();
let params = EnvironmentCreateParams::new("my-dev-env")
    .config(BetaCloudConfigParams::new().networking(network));
let environment_id = client.beta().environments().create(params).await?.id;
```

The string `"my-dev-env"` goes straight into `new`. `BetaCloudConfigParams` is the cloud configuration, and its `.networking(...)` call takes the network settings, which are limited networking in this example. The last line awaits the response and keeps its `id`. Store `environment_id`, because creating a session requires an environment ID.